**Scope for a pre-registered OAuth app in a Claude for Government connector**

The scope entered for a Claude for Government connector with **OAuth (pre-registered app)** authentication should be the one that the MCP server's own API expects. An `api://` scope for an app registered in the agency's tenant is an example. Microsoft Graph scopes such as `Mail.Read` are the wrong choice here, because they would give the connector's server access to members' Microsoft 365 data.